**Keeping Claude from running a Claude Code skill on its own**

Claude uses skills when they are relevant, but some actions, a production deployment for instance, are ones you want to start yourself with `/skill-name`. To take that decision away from Claude in Claude Code, add one line to the YAML frontmatter at the top of the skill's `SKILL.md`. Spell it exactly and keep the YAML valid, because an unrecognized field is silently ignored and broken YAML can drop the limit. The line is `disable-model-invocation: true`.

```yaml
---
description: What this skill does
disable-model-invocation: true
---
```